**The two phases of prompt caching**

Prompt caching for Claude on Amazon Bedrock works in a write phase and a read phase. In the initial request, Claude processes all the content and writes to the cache the work done up to the cache point, the marker that sets where caching ends. Follow-up requests whose content before that marker is identical read the stored work from the cache instead of reprocessing it.